Some tool actions, such as sending an email, may need a person's consent before they run. With the Claude API's Go SDK and its beta `BetaToolRunner`, the surrounding loop cannot withhold a call, because the runner executes tools automatically. The check goes inside the function that implements the tool, before the action itself, and returns an error when consent is missing. That check in the handler is called an approval gate.